**Design note: directory access, async tools and limits for agent work with Anthropic's `ant` CLI**

A team runs `ant beta:worker` and wants to know which December 2026 additions affect its setup. Three releases are relevant.

**Files outside the working directory.** The agent's file tools need a shared data folder and a reference folder that sit outside `--workdir`. Version 2.21.0 (2026-12-16) added `--allowed-root` to `ant beta:worker poll` and `ant beta:worker run` for this case:

```bash
ant beta:worker poll \
  --workdir /srv/agent/work \
  --allowed-root /srv/shared/data \
  --allowed-root /srv/shared/reference
```

Each value must be an absolute path, and the flag is repeated once per directory. The `read`, `write`, `edit`, `glob` and `grep` tools can then use those directories along with `--workdir` and the session's memory stores. Because `write` and `edit` are among those tools, a named directory is open to changes as well as reads. A path that escapes the permitted directories through `..` or a symlink is still refused, and leaving the flag off changes nothing.

**Async tools and custom tool policies.** Version 2.18.0 (2026-12-09) introduced async tools. It added `status` on tool results, a tool named `wait_20261101`, and `capabilities.async_tools`. For Managed Agents, it put `async_tools` on sessions and deployments and `permission_policy` on custom tools.

**Requests that hit a limit.** Version 2.24.0 (2026-12-22) added API support for resumption and server timeouts. Continuing a response that stopped at a limit takes two things: sending the `resumption-2026-10-08` beta and enabling `resumption`. The length of time the server works on a request is set with `server_timeout_minutes`.

A setup that uses all three needs 2.24.0 or later.